A dependency that a Claude Code plugin declares but that isn't installed can be filled in after the initial install, except when it has a `command` source or its marketplace entry sets a `headersHelper`; Claude Code never installs the former or runs the latter. For other dependencies, the missing plugin is installed when the dependent plugin's marketplace auto-updates, when you repeat `claude plugin install` for the dependent plugin, or when you run `claude plugin marketplace add` or `/reload-plugins`.